Yuki tries to reproduce her payroll connector's failure percentage by dividing 5xx responses by successful calls, and her result never matches the Claude developer portal.

The **Error rate (30d)** card, a beta metric for Claude directory servers, uses a different formula. Of the `tools/call` requests received in the last 30 days, it's the fraction that either failed at the request level, for example with a 5xx response or a timeout, or returned an MCP tool result with `isError: true`. Requests turned away for authentication problems aren't counted as errors, but they are included in the total the rate is measured against. Yuki needs to add timeouts and `isError: true` results to her numerator and keep authentication rejections in her denominator only. The card also shows the most common error types.